A folder of recordings, photos and screenshots can be processed with no installation in a `cloud` environment of Claude Managed Agents (beta). Audio and video go to `ffmpeg`. Pictures that need manipulating go to ImageMagick's `identify` and `convert`. Text inside the screenshots calls for optical character recognition, with one condition to note: the language data supplied is English. The tool for that recognition is `tesseract`.